**Before and after: revising an eval plan for a Claude customer-support chat**

A furniture retailer drafted an eval, a set of graded test cases, for its multi-turn support chat built on Claude. The four revisions below came out of an illustrative planning review.

**What a case carries**
*Before:* each case held the customer's latest message.
*After:* each case also holds the photo of the damaged item, the customer profile and the conversation prefix, because the chat endpoint reads all three. Requests into a Claude flow can carry attached files or images, user metadata, summarized memory of earlier conversations or a prefix, and a case includes whichever ones the entry point needs. This endpoint uses no memory, so none is added.

**Order lookups**
*Before:* runs queried the live orders database.
*After:* runs use a test instance. A flow that reads live external state needs fixtures or a test instance to be reproducible, and the team confirmed availability during scoping because it shapes everything that follows.

**Grading unit**
*Before:* every assistant turn was scored independently.
*After:* the conversation outcome is graded, which is the default. The choices are the final response only, each turn, or the whole trajectory. Per-turn scoring can approve a polite refund confirmation that follows an earlier turn picking the wrong order, so it is used only on explicit request.

**Quality checks**
*Before:* no checks were planned.
*After:* the runner, grader and case set are built to satisfy checks on task design, harness design, metrics hygiene, grader design and the ability to detect the change under test. The same checks verify any existing eval that the team reuses, and they run again before the first full paid pass.